Six items fill the rating box on the first page of an initiation report: rating, price, target price, 52-week range, market cap and enterprise value (EV). That page also needs a thesis-focused title in place of an event-driven headline such as "Strong Q4 Results", and its header says "INITIATING COVERAGE" rather than "Company Update". The quality checklist of the initiating-coverage skill, in the equity-research plugin of Anthropic's anthropics/financial-services repository, lists these as Page 1 Requirements.